**I've got a few essays as raw text. Do I have to split them into pieces myself before Claude can cite them?**

No splitting is needed. Send each essay to the Claude Messages API as a plain text document with citations enabled. Plain text is the document type meant for simple text and prose, and the API chunks it into sentences automatically.

Citations that come back for a plain text document locate the passage by character position. The character indices are 0-indexed, so the first character of the document is position 0, and the end index is exclusive. For the text "The grass is green. The sky is blue.", a citation of the first sentence runs from index 0 to index 20, and a citation of the second runs from 20 to 36.